**Q: I assumed the SDK's helper methods were exempt from the structured-output change. I pass them a plain dict as `output_format`. Safe on 1.x?**

No, the exemption depends on what you pass, not on which method you call. In the `anthropic` Python SDK 1.x, a format given as a raw dict moves to `output_config` under the `"format"` key everywhere, helper methods included. Only the helper form that takes a model class keeps working as written:

```python
# raw dict, 0.x: breaks on 1.x, helpers included
output_format={...}

# raw dict, 1.x
output_config={"format": {...}}

# helper form with a model class: leave untouched
output_format=Model
```

Go through each use of `output_format` and look at the value. Dicts get rewritten and model classes on helpers stay, so some `output_format` matches will correctly remain in your code after the upgrade.